**Q: Odd one: my main Claude Code conversation doesn't have Glob or Grep, yet a subagent it started just used Grep. I thought subagents could only get tools the main conversation has. Bug?**

That's expected behavior. The general rule is that a subagent inherits the built-in and MCP tools available in the main conversation, narrowed by Claude Code's filters. Glob and Grep are an exception on some platforms: on macOS, Linux, and WSL, a subagent can receive both tools even when the main conversation doesn't have them. `Glob` and `Grep` are also among the built-in tools that a background subagent keeps, and background is how subagents run by default.